# Choosing between ephemeral and hybrid mode for the claude-cookbooks research agent

The Tier 1 Local Docker setup in Anthropic's claude-cookbooks repository gives the Claude Agent SDK research agent two paths. One is ephemeral, with no server. The other is hybrid, with a server and persisted sessions. The deciding question is whether a conversation will need to be resumed.

| | Ephemeral | Hybrid |
|---|---|---|
| Server | None | FastAPI |
| Working directory | `claude_agent_sdk/` | `claude_agent_sdk/hosting/docker/` |
| How a prompt arrives | `PROMPT` environment variable | HTTP POST to a session |
| Conversation | None to resume | Survives restarts |

**If no conversation will be resumed, choose ephemeral.** Build the `research-agent` image from `claude_agent_sdk/` using `hosting/Dockerfile`, then run it with the API key in `ANTHROPIC_API_KEY` and the one question in `PROMPT`:

```bash
cd claude_agent_sdk/
docker build -f hosting/Dockerfile -t research-agent .
docker run --rm \
  -e ANTHROPIC_API_KEY="$ANTHROPIC_API_KEY" \
  -e PROMPT="What is the Claude Agent SDK?" \
  research-agent
```

**If follow-up questions are expected, choose hybrid.** It is started with `docker compose up --build`. A session, meaning a conversation addressed by its session ID, is not lost when the container stops. After a stop and another `docker compose up`, a follow-up message still finds the agent with its earlier context. The reason is the mount: `./sessions` on the host holds what the container keeps in `/data`.